`GET /v1/skills` is the List Skills operation in the Claude Platform Skills API. As the name says, it lists skills, and the path includes no skill ID.

```
GET /v1/skills
```

It shares its path with Create Skill, which uses `POST`. Appending an ID changes the operation: `GET /v1/skills/{id}` retrieves a single skill, and `GET /v1/skills/{id}/versions` lists the versions of one skill.